Newly promoted to run a customer success group, a manager finds that she can join only a few of her people's calls and loses whole afternoons getting ready for each contract renewal. She wonders whether this is normal for a fast-growing team. Anthropic's OpusClip case study describes the same pain before the company's revenue team adopted Claude Code. Franz-Josef Schrepf, Head of Enterprise Revenue and Partnerships, managed six sales and customer success reps. "I could sit in on maybe two or three calls per week," he said, adding that the rest was invisible unless someone wrote up call notes, which were unreliable. Renewal prep took hours of manual work per account: screenshotting dashboards, downloading contracts, pulling transcripts, copying notes. Context was scattered across five or six tools.